**Someone in my group mentioned a Harvard add-on for Anthropic's bio-research plugin. I think it's a separate download from GitHub. Do I have that right, and what is it for?**

You have it right. The add-on is the tool database MCP server from Harvard MIMS, an integration that provides AI tools for scientific discovery. You install it by downloading `tooluniverse.mcpb` from https://github.com/mims-harvard/ToolUniverse/releases. In the plugin's `start` skill it appears under the placeholder `~~tool database`, as one of two additional MCP servers that Claude mentions while orienting a researcher. Like the other one, a genomics platform server, it is optional and is installed separately from a binary file.